**What a contractor's tagging script could see**

Before handing a script the power to set project tags, consider what comes back: every Claude Admin API request that sets or removes tags returns the project's complete set. Its reach covers private projects and the rest of the organization, apart from projects that answer with a `404` error. In claude.ai, by contrast, setting tags takes edit access to the project. An Admin API key with only `write:project_tags`, a scope for the beta project tag endpoints, thus sees a project's tags.